# Design note: storing Access Transparency events

This note covers a table that keeps copies of `anthropic_access` activities, the records that Access Transparency adds to the Compliance API Activity Feed when Anthropic personnel view covered content.

**Primary key.** Use `id`, which uniquely identifies each activity.

**Ownership columns.** The owning organization arrives in two formats: `organization_id` as a tagged `org_...` value and `organization_uuid` as a UUID. `workspace_id` is a string or null, so its column is nullable. So is the column for `user_profile_id`, a `uprof_...` value sent only if the accessed or preserved content was created under a user profile.

**Verification columns.** The transparency log (beta) is an append-only, signed record that an organization can verify independently of Anthropic's serving systems. `transparency_log_leaf_index` is an integer giving the event's position in that log, counting from zero. It appears whenever the event has a leaf and is absent otherwise. Store absence as null, because 0 is a valid position meaning the first leaf.

`workspace_uuid` needs separate treatment. It is sent when the access was scoped to a workspace and is missing in other cases. The log's leaf fields do not include it, so the table should not label it as covered by an inclusion proof.

**Ingestion.** An existing Activity Feed client can be reused. Add `activity_types[]=anthropic_access` to requests for `https://api.anthropic.com/v1/compliance/activities`. Pagination, the envelope fields `has_more`, `first_id` and `last_id`, and the range filters `created_at.gte` and `created_at.lt` are common to the whole feed.

**Interruptions.** If the Compliance API is turned off, ingestion stops but Anthropic keeps recording. The job can collect those events from the feed once the API is on again.